A long deep research task that should wrap up sooner, or an audit that breaks into many parallel parts, needs more than one agent, as do migrations and cross-checking. In Claude Managed Agents (beta), most work of this shape is best handled by having the agent write a program that the server runs in the background across many agents. That approach is called a dynamic workflow. The agent determines when to start a run, so its system prompt should say when one is appropriate.